**How do I get files out of a Managed Agents sandbox?**

*My Claude agent produces a report during a Managed Agents session. Where should it save the report so that I can retrieve it?*

Have the agent save it in `/mnt/session/outputs/`. Files that an agent writes to that directory can be downloaded with the Files API, and downloading is a free operation.

Don't confuse that path with `/mnt/session/uploads`, which holds the uploaded files you mount as session resources and is read-only. Inputs arrive under `uploads`, and results you want to retrieve go in `outputs`.

To narrow a file list to your session's files, use the `scope_id` parameter, which works under a Managed Agents beta header. In Anthropic's Python SDK it is reached through `client.beta.files`, with the beta passed in `betas`.